# The life of a Claude Code session in the Compliance API activity feed

A Claude Code session is one coding interaction with Claude. The Compliance API activity feed, read with GET `/v1/compliance/activities`, marks three points in a session's life, and each of the three activities identifies the session by `session_id`, a value such as "cse_01HX...".

**Creation.** The `ccr_session_created` activity records a new session. Two optional fields describe its starting context. `agent_id` (for example "cagt_01HX...") is the Claude Code agent attached to the session, and it is omitted when the session began without an agent. `claude_project_id` (for example "claude_proj_01HX...") is the Claude project named at creation, and it is omitted when no project was named at that moment.

**Change.** An update to a session's settings is recorded as `ccr_session_updated`. Its optional `updated_fields` array holds the names of the fields included in the update, such as "add_tags" and "remove_tags".

**Deletion.** The `ccr_session_deleted` activity records that the session was deleted.

All three activities share the optional field `runner_pool_id`, with values such as "ccpool_01HX...". It identifies the self-hosted runner pool that the session was on at the time of the event: the pool it was created on, the pool it was on when updated, or the pool it was on when deleted. The field is null in three cases:

- The session was not on a self-hosted runner pool.
- The session's pool is not known.
- The event was recorded before the field was introduced.

Since these cases share the same null value, a null `runner_pool_id` does not show that a session ran outside a self-hosted pool.